Team admin access on a ClickFunnels account is what a person needs before Claude can be connected to that account. Holding an account is only part of the condition, since the account must come with that level of access. The requirement belongs to the ClickFunnels connector, which the Claude marketplace lists for working with ClickFunnels business data conversationally.